# Worked Example: A Claude Plugin Without a Connector

A small company sells an analytics product with a public CLI that Claude can use directly. The team wants Claude users to produce reports the way the product intends, and it wants to appear in the Claude directory. What should it build?

**Step 1: decide on the connector.** An MCP connector gives Claude access to a product through an MCP server. Claude can already use this product through its public CLI, so the plugin can leave the connector out. The same reasoning would apply to a public API that Claude can use directly. Skills take over the job of teaching Claude the CLI.

**Step 2: write the skills.** Skills exist so that Claude uses a product as designed instead of however each user happens to prompt. The team writes down three things: the sequence of steps for a report, the defaults to apply, and what a good finished report looks like.

**Step 3: consider a command.** Customers run one report every week, and they start it deliberately instead of describing it each time. That fits a command, an optional named action that people run themselves:

```
/your-plugin:weekly-report
```

**Step 4: package it.** One teammate suggests submitting the reporting skill alone. The directory doesn't take a skill on its own, so the skills have to travel inside a plugin.

**Result.** The team ships a plugin with skills and one command, and it has no MCP server to host.